A purchasing manager is sure that his software vendor offers nothing for Claude, since no announcement ever reached him. He may be wrong. The access-ladder reference in the `custom-connector` skill of Anthropic's Claude for Manufacturing plugin says several manufacturing vendors have shipped MCP servers (connectors to their systems) quietly, without announcing them anywhere a customer would see. It therefore calls Tier 1, an existing vendor-native or hosted MCP, the most common good outcome and the one most likely to be missed. The job at that rung is to build nothing, recognize the situation and walk the customer's admin through turning it on. The reference rates Tier 1 the best available outcome, with no repercussion. The only thing given up is whatever the vendor's MCP doesn't expose, which should be named explicitly up front and not discovered later.